**Q: If I share an artifact that calls Claude and it takes off, I'm stuck with the bill, right? And I need an API key first?**

Neither is true. An artifact that uses Claude, meaning a small app built in Claude that calls Claude as people use it, requires no API keys and costs you nothing as its creator. Sharing is free whether 10 people use it or 10,000, because usage counts against each person's own plan limits rather than yours.

On Team and Enterprise plans, people in your organization can use what you share without adding cost for you.